Halfway through a bulk job summarizing survey comments, a market researcher named Ingrid stopped the run. Now she wants to resubmit only the comments that never got processed. She can see how many were dropped but has no list of them.

The Message Batches API in the Claude API keeps those two answers in different places. The number of canceled requests in a Message Batch appears in `request_counts`, in the `canceled` field, for example `"canceled": 10`. That field is a total and does not identify any request. To learn which requests were canceled, Ingrid has to check the individual results within the batch. The number can also be zero after a call to the beta endpoint `POST /v1/messages/batches/{message_batch_id}/cancel`, if the requests were non-interruptible.